**Picking a Claude model for JSON schema responses, by family**

An application that needs responses matching a JSON schema can choose from five Claude model families:

- Fable: `claude-fable-5-2`, `claude-fable-5-1`, `claude-fable-5`
- Mythos: `claude-mythos-5-2`, `claude-mythos-5-1`, `claude-mythos-5`, `claude-mythos-preview`
- Opus: `claude-opus-5-6`, `claude-opus-5-5`, `claude-opus-5`, `claude-opus-4-8`, `claude-opus-4-7`, `claude-opus-4-6`, `claude-opus-4-5-20251101`
- Sonnet: `claude-sonnet-5-6`, `claude-sonnet-5-5`, `claude-sonnet-5`, `claude-sonnet-4-6`
- Haiku: `claude-haiku-5-5`, `claude-haiku-4-5-20251001`

Every model ID above supports the stable feature named structured outputs.